The `test-util` Cargo feature of the Anthropic Rust SDK (in beta) adds a mock client for tests, `anthropic::transport::mock::MockHttpClient`. Create it with `MockHttpClient::new()`, queue a response with `push_message()`, and make calls through `api.client()`. The mock records requests, and `last_request().json()` lets you assert on what your code sent.

```rust
let api = MockHttpClient::new();
api.push_message(Message::mock("Hi!"));

let question = MessageParam::user("Hello, Claude");
let params = MessageCreateParams::builder()
    .model(Model::ClaudeOpus5_6)
    .max_tokens(1024)
    .messages([question])
    .build();
let message = api.client().messages().create(params).await?;

assert_eq!(message.text(), "Hi!");
assert_eq!(api.last_request().json()["max_tokens"], 1024);
```